Anthropic's test client for Claude Fable 5.2 waited 30 seconds for each prompt cache keep-alive request (a `max_tokens: 0` resend of the prefix that keeps the 5-minute cache warm) and had no retry. It abandoned 3 of 886 such requests, all in the schedule with 45-minute pauses. Two sessions were affected. Without them, keep-alive averaged $0.65 USD per 5-issue session. With them, the mean was $0.73 USD, which is $0.20 USD more than the 1-hour cache cost on the same schedule.